Undelivered events in Claude Managed Agents webhooks (beta) come from three causes. First, no endpoint was subscribed to the event's type when it was emitted, and a later subscription doesn't backfill it. Second, the last delivery attempt failed, so the event was dropped without being queued and without any signal of the loss. Third, the endpoint was disabled at the time, and such events aren't replayed. Webhooks aren't a durable log, so list or fetch the resource through the API if you must observe every transition.